**Q: How is Anthropic's internal analytics setup for Claude organized to cut down on errors? I'd like to know which piece handles what.**

Anthropic calls it an agentic data stack, and its June 3, 2026 article "How Anthropic enables self-service data analytics with Claude" says each layer exists primarily to attack one or more of three failure modes.

- **Entity ambiguity** (too many plausible fields for a question): data foundations and sources of truth shrink the space of plausible entities until a single governed answer remains.
- **Staleness** (assets and knowledge going out of date): maintenance and validation processes keep things current as the business changes.
- **Retrieval failure** (the agent missing information that exists): skills make sure the agent reliably finds that answer and uses it correctly.